**Q: My SessionStart hook prints progress while `startup()` is running, but my code sees nothing. Are those messages lost in the TypeScript Agent SDK?**

The output is held for you. `startup()` keeps what the Claude Code subprocess emits before the initialize handshake completes, including a `SessionStart` or `Setup` hook's `hook_started` message. Of the `hook_progress` messages that the hook emits in that period, you receive only the newest one, and it carries all of the hook's output so far. The held messages reach you after you call `.query()` on the returned `WarmQuery` handle and iterate the result.

```typescript
import { startup } from "@anthropic-ai/claude-agent-sdk";

const warm = await startup();

for await (const message of warm.query("What files are here?")) {
  console.log(message); // includes the held messages
}
```